`putAdditionalProperty()` adds one top-level JSON Schema keyword at a time to `JsonOutputFormat.Schema.builder()` in the Claude Java SDK, with each value wrapped by `JsonValue.from(...)`. This is how a raw schema is assembled for structured outputs, which make Claude's response follow it. The finished schema goes into a `JsonOutputFormat`, then an `OutputConfig`, and finally `MessageCreateParams` through `.outputConfig(...)`.

```java
JsonOutputFormat.Schema schema = JsonOutputFormat.Schema.builder()
    .putAdditionalProperty("type", JsonValue.from("object"))
    .putAdditionalProperty("properties", JsonValue.from(Map.of("city", Map.of("type", "string"))))
    .putAdditionalProperty("required", JsonValue.from(List.of("city")))
    .putAdditionalProperty("additionalProperties", JsonValue.from(false))
    .build();

OutputConfig outputConfig = OutputConfig.builder()
    .format(JsonOutputFormat.builder().schema(schema).build())
    .build();

MessageCreateParams createParams = MessageCreateParams.builder()
    .model(Model.CLAUDE_OPUS_5_6)
    .maxTokens(1024)
    .outputConfig(outputConfig)
    .addUserMessage("Extract the city: the meeting is in Lisbon.")
    .build();
```